A safety manager at a remote mine spends her shifts working through checklists and assumes AI consultancies care mainly about banks and shops. Justin Spratt, Executive, AI Partnerships at Quantium, an AI and data analytics company headquartered in Australia, suggested otherwise in a Q&A with Anthropic. He called retail and financial services "the usual suspects" but named mining a meaningful growth area too, because operational safety work at remote sites is checklist-heavy and investment-rich, the kind of work where careful augmentation can move the needle. Spratt credited Quantium's position to two decades of building data assets for banks, governments, retailers and health organizations. When AI became a real category, he said, Quantium already had the data foundation, the customer relationships and the operational track record.